**Code review: upgrading the Anthropic Java SDK from 2.35.0**

The pull request description under review reads:

```text
Bump Anthropic Java SDK 2.35.0 -> 2.45.0
Goals:
1. Move from Claude Opus 4.1 to claude-sonnet-5
2. Use the code_execution_20260120 tool
3. Use the 20260318 web fetch tool
4. Register a client interceptor
5. Handle the model_context_window_exceeded stop reason
```

**Goal 1, change requested.** The motive is sound: version 2.37.0 (2026-06-05) marked Claude Opus 4.1 as deprecated, after 2.25.0 (2026-04-14) had done the same for Sonnet and Opus 4. The target version falls short, though. Support for claude-sonnet-5 was added in 2.46.0 (2026-06-30), one day after 2.45.0.

**Goals 2 and 3, approved.** The `code_execution_20260120` tool was added in 2.42.0 (2026-06-18), and the 20260318 version of web fetch was added in 2.45.0 (2026-06-29). The proposed version includes both.

**Goal 4, approved.** The client gained interceptors support in 2.36.0 (2026-06-04), the feature release right after the current pin. This explains why interceptors were unavailable on 2.35.0.

**Goal 5, change requested.** A stop reason tells the caller why a response ended. The value `model_context_window_exceeded` was added in 2.51.0 (2026-07-23), well after 2.45.0.

**Summary of the review.** Three of the five goals are met at 2.45.0. Raising the target to 2.46.0 adds claude-sonnet-5 but still leaves the stop reason out. Please change the target to 2.51.0 or later, or split goal 5 into its own pull request and land 2.46.0 first.